**Auto-approving tools versus blocking them (Python Agent SDK)**

Approving a tool in advance and forbidding a tool are separate settings in the Python Agent SDK. Tools left off the auto-approval list remain callable by Claude, so that list cannot serve as a fence around the session. Some calls need approval even when their tool is listed. In `ClaudeAgentOptions`, the auto-approval list is `allowed_tools` (default `[]`), and the way to block a tool is `disallowed_tools`. A task-tracking tool placed in `allowed_tools` also causes Claude Code to opt the session in to task tracking tools.

```python
from claude_agent_sdk import ClaudeAgentOptions

options = ClaudeAgentOptions(
    allowed_tools=["Edit"],      # auto-approved
    disallowed_tools=["Bash"],   # blocked
)
```